**I want to bookmark the exact instructions Claude Fable 5 gets inside the Claude apps. I dug through the prompt engineering guides with no luck. Am I in the wrong part of the docs?**

Yes, look in the release notes instead. The Claude Platform release notes include a system prompts overview page at platform.claude.com/docs/en/release-notes/system-prompts/overview, and Claude Fable 5 has an entry of its own there. Add the `#claude-fable-5` anchor to your bookmark to land directly on it:

```
https://platform.claude.com/docs/en/release-notes/system-prompts/overview#claude-fable-5
```

That entry holds the system prompt for Claude Fable 5 as used on claude.ai and the Claude apps. Claude Fable 5 is a legacy model, and the current Fable model is Claude Fable 5.2, so check that the version you bookmark is the one you mean.